**Our self-hosted Claude Managed Agents server has been refusing the dispatcher's environment key. Is that why storage use on the Kubernetes cluster isn't dropping?**

It could well be. The dispatcher is what deletes sessions' `/workspace` volumes, and it frees none while the server refuses its environment key. The same pause happens while it can't reach the server at all. An environment key is valid for 365 days, so check for expiry with `kubectl -n cma describe secret cma-environment` if the charts created the key.

Also look at your storage class. When its reclaim policy is `Retain`, a volume's disk and the files on it outlast any deletion, even an uninstall.